How should a Claude Enterprise job follow recent changes to chats belonging to a handful of named users? Asking the Compliance API's List chats endpoint for `user_ids[]` together with an `updated_at.*` bound is deprecated, and September 22, 2026 is the date after which it is rejected with a 400 error. User filtering stays appropriate where `created_at` order is wanted. For update tracking, pick those users' chats out of the unfiltered, organization-wide listing sorted with `order_by=updated_at`.